The `create` methods for agents and environments in Claude Managed Agents (beta) belong in a setup step. They are the alternative for projects that must create these objects in code instead of syncing version-controlled files with `ant apply`, which is the recommended route. Whatever IDs the calls return should be stored and reused afterwards. In the Anthropic Rust SDK, the setup step captures them like this, where `env_params` and `agent_params` are the prepared create parameters:

```rust
let environment_id = client.beta().environments().create(env_params).await?.id;
let agent_id = client.beta().agents().create(agent_params).await?.id;
```